**Writing keyboard shortcuts for computer tool calls in the Claude Messages API**

To express a shortcut, modifiers and the key are joined with "+", producing strings such as "ctrl+shift+Escape", "ctrl+s" and "alt+Tab". Upper or lower case in a key name makes no difference. Supported common names cover "Up", "Down", "Left", "Right", "Home", "End", "Page_Up" and "Page_Down", along with "BackSpace", "Delete", "Escape", "Tab" and "Return". These rules govern the `key` action in the computer toolset of the Claude Messages API.

```json
{"text": "ctrl+shift+Escape"}
```